**Leaving while a side question is still answering**

You don't have to wait for a side question to finish before stepping out of a Claude Code background session. The answer continues to be produced after you go back to agent view (`claude agents`, research preview), and when you attach again the overlay comes back showing either the ongoing question or the finished answer. The key that does this is `←`, pressed with the `/btw` overlay open, on Claude Code v2.1.257 or newer.